**I keep seeing "permission mode" mentioned for Claude Code. What is it, and how many are there?**

Think of the permission mode as the session-wide default for approvals: it sets the baseline for how Claude Code handles approval in that session. There are six values to choose from:

- `default`
- `acceptEdits`
- `plan`
- `auto`
- `dontAsk`
- `bypassPermissions`

The mode is the broad setting. When you need control over a particular tool or argument pattern, Claude Code has a separate mechanism called permission rules, which are settings entries that sit on top of whichever mode is active. If an interface shows you a mode named Manual, that is the `default` mode under its display label.